On the **Client authentication** tab in the Claude Console, the developer of a fishing-charter booking site can't find the system that signs her server's tokens. She is setting up login with Claude accounts and prefers signed tokens to a stored secret.

The **Identity provider** setting of a confidential client for signing in with Claude (a Beta Service) names the issuer that signs the back end's tokens. AWS, Google Cloud, and Kubernetes are examples. To add a missing one, she clicks **Register a new issuer**, fills it in, and clicks **Register**.

Her provider doesn't have to be one of those three. Another OpenID Connect (OIDC) provider works as a federation issuer on one condition: it must let her set the JWT's audience. That matters because each client assertion's `aud` claim has to equal the **Expected audience** that the tab displays after saving.